**TypeScript project via `/new-sdk-app`: what gets scaffolded?**

The agent-sdk-dev plugin's `/new-sdk-app` command has Claude create the project directory for your Claude Agent SDK application if it doesn't exist, then initialize the package manager:

```bash
npm init -y
```

Claude sets up `package.json` with type "module" and with scripts, one of which is a "typecheck" script. It also creates a `tsconfig.json` with settings suited to the SDK. The starter file is either `index.ts` or `src/index.ts` and holds a basic query example. The command calls for that file to include proper imports and basic error handling, and to use modern syntax and patterns from the latest SDK version.